# Design Note: The Files in a Claude-Built AI Governance Package

When a nonprofit asks Claude for an AI usage policy, the person asking can choose the output formats. The example prompt in Claude Academy's "Generate an AI policy" use case requests a comprehensive, board-ready Word document and a simpler Markdown (md) version for the website. The result shown in that example pairs two deliverables: a Word policy and an Excel implementation workbook.

**The Word document states the rules.** After an executive summary, it covers Governance Framework, Data Privacy & Protection, Appropriate Use Cases, Staff Guidelines, Ethical Standards and Implementation Plans, with templates and forms in appendices. Its formatting suits a board presentation.

**The Excel workbook tracks whether the rules are followed.** Its tabs handle:

- use case requests, from intake to approval
- risk assessment with scoring rubrics
- training completion against a staff roster
- vendor evaluation for AI tool procurement
- compliance monitoring on a quarterly review schedule
- a log of policy exceptions

Data validation dropdowns, conditional formatting that highlights risks, working scoring formulas, frozen headers and an executive dashboard are built in.

**Follow-up prompts supply the communication pieces.** Continuing the same conversation, the user can ask Claude for staff training slides and handouts with decision trees showing when to use AI and when to escalate to human judgment. A PowerPoint deck can introduce the policy to the board. Donor messaging can be drafted for annual reports, website FAQs and replies to direct questions.